A platform team at a logistics firm has four MCP servers written by four different engineers: one in TypeScript on npm, one in Python on PyPI, one in C# on NuGet and one in Rust on crates.io. Their lead, Daniel, assumes he will have to repackage everything into a single format before any of it can be listed publicly.

He won't. The MCP Registry, currently in preview, accepts several package types, among them npm, PyPI, NuGet and Cargo (Rust). What differs is how the registry confirms that the publisher owns the package, because every type has its own verification method. An npm package proves ownership through an `mcpName` property in `package.json`. PyPI and NuGet packages prove it through an `mcp-name:` string in the README. Daniel should check the method for each ecosystem separately, since one recipe does not cover all four.